**Q: So I sketched this neat design over the weekend: one agent plans, one executes, one reviews, one iterates. It looks tidy on a whiteboard. What could go wrong?**

Anthropic has watched that design run into trouble. In "Building multi-agent systems: When and how to use them" (January 23, 2026), it reported observing teams build separate agents for planning, execution, review and iteration, only to discover two problems: the systems lost context at each handoff between agents, and they spent more tokens coordinating than executing. Anthropic also gives a general warning about overhead. Every additional agent in a multi-agent system is another potential point of failure, another set of prompts to maintain and another source of unexpected behavior.